`ModelContextProtocol`, the MCP C# SDK library, supplies tools that work directly with an `AnthropicClient` from the Anthropic C# SDK once that client is exposed through the `IChatClient` interface. Its `McpClient` is created with an endpoint, the result of `ListToolsAsync` goes into `ChatOptions.Tools`, and the options are passed to `GetResponseAsync`:

```csharp
using Anthropic;
using Microsoft.Extensions.AI;
using ModelContextProtocol.Client;

AnthropicClient client = new();

IChatClient chatClient = client.AsIChatClient("claude-opus-5-6")
    .AsBuilder()
    .UseFunctionInvocation()
    .Build();

McpClient learningServer = await McpClient.CreateAsync(
    new HttpClientTransport(new() { Endpoint = new("https://learn.microsoft.com/api/mcp") }));

ChatOptions options = new() { Tools = [.. await learningServer.ListToolsAsync()] };

Console.WriteLine(await chatClient.GetResponseAsync("Tell me about IChatClient", options));
```